The developer of a warehouse stock assistant rebuilds the conversation by hand after each lookup: she copies only the pieces of Claude's reply that look relevant, then adds a separate message for every result. A manual tool loop on the Anthropic Java SDK's beta Messages API uses a simpler shape, with two additions per iteration. First, `addMessage(response)` appends Claude's reply unchanged, thinking blocks included. Second, `addUserMessageOfContentBlockParams(toolResults)` appends a single user message holding one `tool_result` for each `tool_use` block, where `tool_use` is Claude's call and `tool_result` is your answer to it.

```java
createParamsBuilder
    .addMessage(response)
    .addUserMessageOfContentBlockParams(toolResults);

response = client.beta().messages().create(createParamsBuilder.build());
```

Here `createParamsBuilder` is a beta `MessageCreateParams.Builder`, `response` is the latest `BetaMessage`, and `toolResults` is a `List<BetaContentBlockParam>`. If Claude requests three stock lookups in one reply, all three results travel together in that one user message.